An IT administrator, Gwen, gets a ticket from an engineer on the company's Enterprise plan: he wants Claude to operate an app on his screen but can't switch the ability on. The feature is computer use in the Code tab of Claude Desktop, which is in public beta for Team and Enterprise plans and has two extra requirements there.

First, the engineer needs Claude Desktop v18.33141.0 or later, so Gwen checks his version. Second, someone with the Owner role must turn on computer use in **Organization settings > Capabilities** at https://claude.ai/admin-settings/capabilities. If Gwen isn't an Owner, she forwards the request to one.

The setting isn't open to everyone, since some organizations can't turn on computer use. The usual platform conditions also hold: Windows, or macOS 14 or later, with the app running.